`forceLoginMethod`, the Claude Code setting that restricts which kind of account users log in with, is not applied the same way on every login path. The VS Code extension, the Agent SDK, `claude setup-token`, and `/install-github-app` apply the restriction. The terminal's interactive login screen, which appears through `/login` or first-run onboarding, can pre-select the configured method without enforcing it.